Timing logs sometimes show that Claude answers quickly and the agent then sits waiting on its tools. On the Claude API, the response depends on the tool. Read-only calls that don't depend on one another can be started as they finish streaming and executed concurrently, with repeats cached and timeouts set. A custom tool whose run lasts minutes calls for async tools, with care to handle tool output safely. A tool with side effects or a required order needs caution, and a near-instant tool is a case to skip.